**Decision guide: what `find-discussions` calls for once a Slack search has run**

The partner-built Slack plugin in Anthropic's knowledge-work-plugins GitHub repository has a command named `find-discussions`, which looks across Slack channels for conversations on a topic. Once the search for matching messages is done, its instructions to Claude depend on what came back.

**Nothing was found.** Claude is told to suggest alternative search terms or broader queries that the user could try.

**Some results stand out as the most relevant.** Those are the ones to open in full. The command names the `slack_read_thread` tool for this, which fetches the entire thread conversation so that the complete context of the discussion is captured.

**Many discussions match.** The output has a ceiling. The instruction reads: "Limit output to the top 5-10 most relevant discussions to keep results manageable." A topic with dozens of matching conversations is thus reported as a short selection ranked by relevance.

**Related conversations appear in several channels.** When discussions are connected and span multiple channels, Claude is directed to group them together in the results.

**A discussion reached an outcome, or left something open.** The command asks Claude to highlight three kinds of content wherever they occur: conclusions, decisions and unresolved questions.

These cases can overlap in a single run. A widely discussed topic might call for reading several threads with `slack_read_thread`, grouping the cross-channel ones, marking the decisions and open questions in them, and trimming the list to between five and ten discussions.